**Enum tools and structured outputs for classification**

A tool with an enum field and the structured outputs feature are the two recommended ways to run classification on Claude without prefill. With the first, you define a tool whose enum field lists your valid labels. With the second, Claude's response follows a schema that you supply. Both replace prefill, a partial assistant message for Claude to continue, which Claude 4.6 and later models and Claude Mythos Preview reject with a 400 error on the last assistant turn.